The gateway in the Kubernetes tier of the Claude Agent SDK hosting cookbook accepts the same path and request shape as Tiers 1 and 2: `POST /sessions/{session_id}/messages` with a JSON `prompt`. The base URL changes, and a bearer token identifying the calling tenant is required. Here `ALICE_TOKEN` holds the demo token that `kind-quickstart.sh` prints for tenant `alice`:

```bash
curl -N -X POST http://localhost:8080/sessions/demo/messages \
  -H "Authorization: Bearer $ALICE_TOKEN" \
  -H 'Content-Type: application/json' \
  -d '{"prompt": "What tools do you have?"}'
```

The first request on a new `session_id` claims a pre-warmed standby pod, or spawns one if the pool is empty. Later requests with that ID route to the same pod.